Claude desktop app version 19.39161 or later lets Claude Science code that runs directly on Windows use a package mirror, an organization's own source of packages. Two conditions apply to the mirror in this mode: it serves Python packages, and it needs no login. Conda packages don't work yet when code runs directly on Windows.